For recognition, rewards and reporting tools in Claude Code, the Claude plugin marketplace has an entry named Bonusly. All three kinds of tool are Bonusly tools, and the plugin that provides them carries the same name. The marketplace page, found at claude.com/marketplace/plugins/bonusly, shows the label "Anthropic verified" on the Bonusly plugin.